Most settings at `claude.ai/admin-settings/claude-tag` belong to Owners, who on the Enterprise plan can pass the majority of them on with the **Claude Tag Admin** permission. A small set can also be handled for one Slack channel by someone assigned to it: the channel instructions, the default model, added repositories, and the credentials and plugins in that channel's bundle. The person with that per-channel assignment is a Claude Tag channel manager, a role available on the Enterprise plan.